`client.messages.stream()` is the simplified text streaming interface of the Claude Python SDK. It is used as a context manager, in a `with` statement, and the `stream` object it provides has a `text_stream` attribute that yields the text of the reply chunk by chunk. In this example `client` is the SDK client, `model` is the model name and `messages` is the conversation.

```python
with client.messages.stream(
    model=model,
    max_tokens=1000,
    messages=messages
) as stream:
    for text in stream.text_stream:
        print(text, end="")
```